**Getting `TodoWrite` in place of the Task tools**

A Claude Code or Agent SDK session with todo tracking gets one of two tool sets. The usual one is the group of four Task tools, `TaskCreate`, `TaskGet`, `TaskUpdate` and `TaskList`. The alternative is the single `TodoWrite` tool, which replaces those four. The choice applies to sessions where task tracking is available, meaning by default on Claude Opus 4.7, Claude Sonnet 4.6, Claude Haiku 4.5 and earlier models, or through an opt-in on others. To get `TodoWrite`, set `CLAUDE_CODE_ENABLE_TASKS=0`.